**What code execution is suited for**

Code execution, the Messages API tool that lets Claude write Python and run it in a container on Anthropic's side, suits questions that need math across many files. Consider Meridian, a fictional engineering consultancy with 12 CSV files. Each file belongs to one pump station and holds a year of flow readings. Meridian wants to know whether any station ever went over its design capacity and, if so, when. With code execution, Claude runs Python over the files and answers from what that code prints.